# Recipes: editing `$thread->params()` in PHP before starting a new thread

In the PHP SDK, the thread helper for message threads (a beta that keeps a conversation on the server between requests) exposes its fields and conversation through one call:

```php
$params = $thread->params();
```

Each recipe changes those values and then starts a new thread from them. The helper makes none of these changes for you.

**Stay on the fallback model.** This applies to server-side fallback on the Claude API, when `usage.iterations` contains a `fallback_message` entry. Set `model` to the `model` named in that entry and leave `fallbacks` out. Keep the `server-side-fallback-2026-07-01` beta header on the request. Use parameters that this model accepts, because the API might reject values copied from your first request. The API stores this thread at once, and it stays on the fallback model.

**Keep only the compaction summary.** This applies to compaction at a token threshold on the Claude API, Claude Platform on AWS and Claude in Microsoft Foundry. Verify first that the compaction block's `content` is not `null`. Then replace `messages` with a single `assistant` message whose only content is that block. When the response's `stop_reason` is `"refusal"`, the helper has already taken back the messages you passed to that call, and your next request must include them.

**Discard a partial response.** After a stream from `$thread->sendStream(...)` drops, the helper retains the finished blocks and the received text, and its next turn is a create request with the full conversation. Ordinarily you answer any trailing tool calls in your next message. With a strict tool or a JSON output format, leave those calls unrun. Remove the trailing `assistant` message from `messages` if it is there, so the new thread ends with your last message.